**Telling tunnels apart in Terraform**

An identifier that begins with `tnl_` uniquely identifies an Anthropic tunnel. A tunnel can also have a name meant for people to read, between 1 and 255 characters long, though that name is null when unset. Code that handles the name should allow for the null case. In the public beta Anthropic Terraform provider, the identifier is `id` and the name is `display_name`, both read from the `items` list of the `anthropic_beta_tunnels` data source.

```hcl
data "anthropic_beta_tunnels" "found" {}

output "named_tunnel_ids" {
  value = [for t in data.anthropic_beta_tunnels.found.items : t.id if t.display_name != null]
}
```